A support team lead notices that his teammates' questions reach the AI agent, yet he cannot explain how a finished answer gets back onto the correct ticket. He wants to trace the return trip before the team relies on it.

The return trip is the outbound half of the Linear × Claude Managed Agents quickstart in the anthropics/claude-quickstarts repository. Claude runs on Anthropic infrastructure until its session goes idle. A `session.status_idled` event then arrives at the bridge's `/managed-agents/webhook` route. The bridge calls `sessions.retrieve`, reads the session's metadata (`linear_session_id` and `linear_org_id`), and posts the reply to Linear with `createAgentActivity`. It has to read the metadata because the bridge is stateless and has no other routing state.

The file to study is `src/managed-agents-webhook.ts`. It runs `beta.webhooks.unwrap`, filters by metadata and posts the reply.